Elena, the only developer at a small accounting practice, has read her logs, verified her credentials and tested with curl, and her Zoom Team Chat bot still fails. She needs to know where to ask and what to send.

The Team Chat troubleshooting guide in the partner-built Zoom plugin for Claude (anthropics/knowledge-work-plugins) names three places to get help: the Zoom Developer Forum (devforum.zoom.us), GitHub Issues on zoom/chatbot-nodejs-quickstart, and Developer Support (devsupport.zoom.us).

It lists five things to include in a support request:

1. The Zoom app type (General App OAuth)
2. The full text of the error message
3. A code snippet, sanitized so that it contains no credentials
4. Steps to reproduce
5. Expected versus actual behavior

Elena strips her credentials out of the snippet before she posts the request.